**The `type` of an `mcp_server_errors` entry**

`type`, on an entry of `mcp_server_errors` in Claude Code's `system/init` event, is a skip category for an `--mcp-config` entry that config validation skipped during a `claude -p` run. Categories include `unknown_type`, `url_missing_type`, `invalid_config`, and `reserved_name`. These four are examples and other values can occur, so a program that meets a `type` it doesn't recognize should treat the entry as a generic skip.